After switching to the hosted screen-control declaration, a contractor finds that his dispatcher breaks: it looks for a field saying which action to perform, and the field is gone. This is how `computer_toolset_20260801`, the computer toolset on the first-party Claude API, is shaped. Its member calls are ordinary `tool_use` blocks named after the action, such as `left_click` or `zoom`. Each carries `toolset_name: "computer"`, and the input has no `action` field.

The computer-use-best-practices demo in anthropics/claude-quickstarts shows a fix. Its `ToolCollection.run` routes on the pair `(toolset_name, name)` and folds the name back into `action`. The existing explicit `ComputerTool` then serves both the explicit and the hosted declarations. That class implements every member, including `zoom`, which the toolset enables by default, so his handler should expect `zoom` calls as well.